A data engineer has had Claude Code open in a terminal since morning. At noon she enables a plugin for her claude.ai account in the browser, switches back to the terminal, and waits for it to arrive. Nothing is downloaded.

That delay follows from how terminal sessions sync plugins from claude.ai. Claude Code v2.1.273 or later performs the sync once per start, for users signed in with their claude.ai account. A plugin switched on for the account while a terminal session is running gets downloaded the next time Claude Code starts. Switching one off works the same way: removal happens at the next start.

So she exits and launches Claude Code again. Because the sync is a background job, it may finish after the new session opens. If she sees `Plugins changed. Run /reload-plugins to activate.`, running `/reload-plugins` loads the plugin.